An older `@anthropic-ai/sdk` showing up next to 1.0.0 in a TypeScript project points to a platform package that was not upgraded. Pre-v1 releases of `@anthropic-ai/aws-sdk`, `@anthropic-ai/bedrock-sdk`, `@anthropic-ai/foundry-sdk`, `@anthropic-ai/google-cloud-sdk` and `@anthropic-ai/vertex-sdk` require a core SDK version below 1, so the package manager adds one for them. Their v1 releases require v1 of the core SDK, which is why the move to Claude API version `2026-10-21` should include them. The exception is code calling models numbered 4.6 or lower on Amazon Bedrock, which stays on the SDK version it already uses.